**Q: I've already got a pile of MCP servers set up in Cursor and a few more in Claude Desktop, and I really don't want to type them all in again just to poke at them in the MCP Inspector. Is there a shortcut?**

Yes. Go to the Servers screen in the MCP Inspector and use **Add Servers**, which imports MCP servers that you have already configured elsewhere. It parses the client configs of Claude Desktop, Cursor, Cline and VS Code directly, so both of your sets are covered. Add Servers accepts a second kind of input as well: a server's own MCP Registry `server.json` file. Imported servers are merged into the active catalog, the Inspector's writable server list.